Claude Platform on AWS and Claude Models on Google Cloud (Anthropic managed) separate zero data retention (ZDR) traffic for Covered Models with workspaces, one for each traffic group under the Legacy ZDR setup. The difference from the standard steps is in routing: the platform specifies the workspace on each request instead of creating a key for each workspace. On Microsoft Foundry, the platform asks its Anthropic account team. On all of these, it contacts that team before accepting the terms and waits for confirmation that ZDR is on before moving eligible traffic.